`BetaAnalyticsUsageMetrics` is the object that holds the token usage of one row in the Claude API's beta organization analytics usage endpoint. That endpoint, GET `/v1/organizations/analytics/usage`, is titled "Get Token Usage By Dimension" and covers a date range. The metrics object is distinct from `BetaAnalyticsUsageGroup`, which holds the dimension values that the row is broken out by.